**`fallback_message` in `usage.iterations`**

An entry with `type` equal to `"fallback_message"` in `response.usage.iterations` shows that a fallback model served the turn. It appears with server-side fallback, the beta Messages API feature (Claude API and Claude Platform on AWS) that retries classifier-blocked Claude Fable 5 turns on Claude Opus 4.8. With the Anthropic Python SDK:

```python
def served_by_fallback(response):
    iters = getattr(response.usage, "iterations", None) or []
    return any(
        (i.get("type") if isinstance(i, dict) else getattr(i, "type", None))
        == "fallback_message"
        for i in iters
    )
```

This is the reliable test. It also catches sticky-served turns, which are routed directly to the fallback model after an earlier turn fell back and carry no `fallback` content block.